# Worked Example: A Departing Engineer

The `infringement-triage` skill in the ip-legal plugin (part of Anthropic's claude-for-legal repository) includes this sample invocation:

```
/ip-legal:infringement-triage "former engineer took notes on our model architecture to a competitor — possible trade secret?"
```

**Step 1: State the standard.** The skill defines misappropriation as acquisition by improper means, or disclosure or use in breach of a duty. Citing 18 U.S.C. § 1839(6), it lists improper means as theft, bribery, misrepresentation, breach or inducement of breach of a duty to maintain secrecy, and espionage, whether electronic or otherwise.

**Step 2: Work the former-employee pattern.** For the engineer, Claude is told to examine the new employer, any overlap in the work and the timing of the departure. It also looks at which documents were taken and whether they came back, what the access logs show, which recruiting channels were used, and what assignment and invention-assignment agreements exist.

**Step 3: Test other explanations.** If the information may have been disclosed inadvertently, two questions apply. Did the person who disclosed it have a duty? Did the recipient know, or have reason to know, of the breach? Reverse engineering counts as a defense only when the means were lawful, and Claude is to flag whether it is plausible on these facts.

**Step 4: Group the flags.** The trade secret output has three groups: secrecy, measures and misappropriation. Each one records what favors the company and what favors the accused, and routing follows the posture. The result is a set of flags for an attorney, not a finding about whether the engineer misappropriated anything.